**Repository plugins in the cloud, and a hook that breaks there**

Tunde maintains an open-source library and keeps his Claude Code extensions in the repository so contributors share them. In a cloud session, shell commands suddenly stop going through. One of his plugin's hooks calls a helper script kept a directory above the plugin.

Claude Code 2.1.335 (December 3, 2026) added support for cloud sessions loading the plugins and mods in a repository's `.claude/skills` folder, which is why his plugin is active there. The addition came with a warning: a hook that reaches out of its plugin's folder with `../` fails in a cloud session, and it can block shell commands.

That warning matches Tunde's symptom. He searches the plugin's hooks for `../`, moves the helper script inside the plugin's own folder and updates the path so the hook no longer leaves that folder.